The Claude API error below is a 400 `invalid_request_error` meaning that the requested model has no extended thinking, the deprecated fixed-budget setting that uses thinking type `"enabled"` and `budget_tokens`.

```text
"thinking.type.enabled" is not supported for this model. Use "thinking.type.adaptive" and "output_config.effort" to control thinking behavior.
```

Resolve it by migrating the request: switch to adaptive thinking and control thinking behavior with `output_config.effort`.